**Briefing: the Slack plugin's `draft-announcement` command**

Among the partner-built plugins in Anthropic's GitHub repository anthropics/knowledge-work-plugins is one for Slack, and its `draft-announcement` command is defined in partner-built/slack/commands/draft-announcement.md. The command's own description reads "Draft a well-formatted Slack announcement and save it as a draft". Its input is whatever topic or context the user supplies, which the command refers to as `$ARGUMENTS`.

Before writing anything, Claude is told to ask clarifying questions. There are five of them: which channel the announcement should be posted in, who the target audience is, what the key message or call to action is, whether a deadline or date needs highlighting, and what tone fits, with formal, casual and urgent as the options. Any question that the supplied context already makes clear is skipped, so a user who names the channel and the audience up front is asked only about the rest.

With the answers in hand, Claude composes the text. The command sets out how an announcement should be organized. The most important information comes first, under the instruction "don't bury the point". The opening line should be clear and descriptive enough to work as a headline. Where it applies, the message closes with a clear call to action or next step.

The result is never posted by the command itself. The announcement is saved as a draft in Slack, and the final instruction has Claude let the user know that the draft is ready. From there the user reviews it and sends it from the Slack client.